**Q: Quick check on the Preset CLI Skills plugin: the CLI it uses is `sup`, so the PyPI package is also just called `sup`, right?**

No, the two names differ. The command-line tool that drives the Preset CLI Skills plugin is called `sup`, but its package on PyPI, the Python Package Index, is named `superset-sup`. The plugin's listing in the Claude marketplace gives both names together, describing workflows "driven by the `sup` CLI (PyPI package `superset-sup`)." Look for `superset-sup` when you want the package on PyPI, and expect `sup` when the plugin's shell, scripting and CI/CD workflows refer to the CLI itself.